A civil engineer at a municipal works office has been wondering whether anyone in her own field, not just software developers, has built something practical with an AI coding tool. She wants a real example from transport work before she spends time on it herself.

One such example is TARA, an AI tool for road appraisal, meaning the economic assessment of a road. A transport engineer based in Kampala built it using Claude Code. That engineer's work was the subject of a Code with Claude session, whose page address gives the title as "How I used Claude Code to build an AI road appraisal tool." She can find the session on claude.com at the path `code-with-claude/session/ldn-ext-how-i-used-claude-code-to-build-an-ai-road-appraisal-tool`.